Rerunning `npm run sentry-login` is the wrong response when credential validation says `invalid`, when the first fix fails with `mcp_authentication_failed_error`, or when tool results contain 403s in the Sentry autofix quickstart from anthropics/claude-quickstarts. Each symptom means SSO enforcement or a similar organization policy is refusing the user-bound MCP OAuth token. Switching to an org-issued token is blocked by a header mismatch: that token requires `Authorization: Sentry-Bearer`, while the vault sends only `Bearer`. The quickstart's CLAUDE.md calls this the SSO limitation and has Claude point the user to the README's "Known limitations".